A student team at a hackathon wants words to appear on screen as someone speaks into a laptop's browser microphone. They have Zoom Scribe credentials and wonder how often to send audio.

The Scribe runbook in the partner-built Zoom plugin for Claude calls this browser microphone pseudo-streaming: short repeated chunks uploaded through the async fast-mode wrapper. It recommends starting with a chunk size of `5 seconds`, treats `5-10 seconds` as acceptable, and keeps only `2-3` chunks in flight at once. That cadence gives incremental transcript updates without holding a single long browser request open.

The approach suits their demo, but the runbook warns against treating it as the default production solution for live transcription. If the team later needs a live-audio product, or true continuous low-latency media instead of chunked uploads, the runbook prefers `rtms` over `scribe`.